Finishing an import with the Anthropic Terraform provider involves a manual edit between two plans. The first plan writes configuration for the imported objects, but it leaves out three kinds of values: secrets, skill files and URLs. You add them yourself, confirm the result with a plain `terraform plan`, and complete the import with `terraform apply`. The file you edit is `generated.tf`, which comes from this command, run after you add the `import` block:

```bash
terraform plan -generate-config-out=generated.tf
```